**`codeSessionRetentionDays` and visited addresses**

`codeSessionRetentionDays` can shorten how long the built-in browser in Claude Desktop on third-party (3P) keeps visited addresses. In version 20.3155.0 or later, while the pane's **Keep cookies** setting is **Shared**, the app stores these addresses encrypted on the device, and the address box in **Code** suggests pages that the user visited in the last 30 days. If the key's period is shorter, the app deletes the addresses after that period. Addresses aren't kept in a HIPAA-ready organization on the Enterprise Admin Console.